**Our deploy job runs `terraform apply` with nobody at the keyboard. Storing a Claude API key as a secret is the normal approach, right?**

For the `anthropics/anthropic` Terraform provider (in beta) on the Claude API, the recommended pipeline credential is a Workload Identity Federation profile, not an API key. The job selects that profile by naming it in the `ANTHROPIC_PROFILE` environment variable:

```bash
ANTHROPIC_PROFILE=<profile> terraform apply
```

An API key is only the fallback for cases where neither federation nor `ant auth login` works. If you move an existing job over, stop exporting `ANTHROPIC_API_KEY` and `ANTHROPIC_AUTH_TOKEN`, because either one silently wins over every profile unless the provider block sets `profile`. The federation environment variables, such as `ANTHROPIC_FEDERATION_RULE_ID`, are not a substitute for the profile.